**IFTTT in the Claude Marketplace**

The Claude marketplace carries a listing for IFTTT at claude.com/marketplace/plugins/ifttt, under the tagline "Connect, control, and automate 1,000+ apps with IFTTT". An Add to Claude option on that page is how the integration is added.

Three broad abilities come with the connection, according to the listing. Once IFTTT is connected, Claude can run actions, query data, and manage the user's automations across 1,000+ services. The listing then breaks this down into more concrete work: Claude can look through the user's apps for information, carry out tasks on demand, and build new Applets or update existing ones on the user's behalf. An Applet is the kind of IFTTT automation that Claude creates and manages through this integration.

Plain natural language typed into the chat is the way to ask for any of this. The listing names three kinds of job that a user can hand over in this way:

1. Repetitive tasks, which Claude handles so the user saves time.
2. Data that needs to be kept in sync between productivity apps.
3. Smart home devices, which can be controlled directly from the conversation.

Behind these abilities sits a set of 14 tools that the integration makes available to Claude. Two of them, `run_action` and `run_query`, execute things, while four others deal with Applets.